**Claude for Excel: what-if scenarios**

Claude for Excel runs what-if scenarios. The user changes an assumption, and Claude recalculates and summarizes what shifted across departments, totals and downstream calculations. The Claude Academy HR headcount planning tutorial uses this prompt: "Update the plan to assume 15% attrition instead of 10%. Show me what changes across departments." Claude updated the model and returned a before/after comparison by department. Claude for Excel is available on all paid plans.